When a hotel's virtual concierge learns that a guest is traveling with toddlers, the backend rebuilds the top-level instructions to favor family activities. The app runs on Claude Opus 4.6 and is moving to Claude Opus 5.6.

On Claude Opus 5.6, changing the `system` prompt mid-conversation can fail the prefix check, the Claude API's verification that everything before a returned `thinking` block is unchanged. The replacement is to leave the original prompt alone and append a `role: "system"` message holding the new instructions. That pattern is append-only, and it also keeps prompt cache hits. It works only on a supported platform, which the developer should confirm first.

Timing matters for this hotel. Claude Opus 4.7, 4.6, 4.5, 4.1, and Claude Sonnet 5 don't support these messages, so the change can't ship ahead of time and belongs in the same release as the model switch.